**Q: Surely the most realistic test of my MCP server is connecting it to Claude Code and asking for a room. Why add another step?**

That test mixes two moving parts: Claude chooses the tool and the inputs, and your MCP server does the work. If Claude replies that no room is free for six people at 10 a.m., you first have to work out which tool it called and what it sent before you can even examine the server.

Call each tool yourself in the MCP Inspector, the testing tool from MCP's maintainers, before connecting to Claude. There you take Claude's place: you pick the tool and inputs, and the server returns exactly the result Claude would get. If `find_available_rooms` misses an open room, the bug is in the MCP server.